**Q: Someone told me Claude Code was only about halfway adopted at Brex when Anthropic profiled them. True?**

That's accurate. Anthropic's article "How Brex improves code quality and productivity with Claude Code," dated October 30, 2025, reported that Claude Code, Anthropic's agentic coding solution, had seen 50% adoption across the org. Sumeet Marwaha, Brex's Head of Data & Analytics, was hoping to reach 100% adoption by month's end. The 50% figure was the level reached at the time, while the 100% figure was Marwaha's hope and was not reported as a result.